# Code review: a TeammateIdle quality gate in Claude Code

The change under review adds a command hook for Claude Code's `TeammateIdle` event. That event runs when a teammate in an agent team has finished its turn and is about to go idle, so it is the place to enforce checks such as passing lint or existing output files. The submitted script reads the event JSON from stdin:

```bash
#!/bin/bash
input=$(cat)
echo "$input" | jq -c '{team_name, agent_id}' >> ~/teammate-idle.log

if [ ! -f "./dist/output.js" ]; then
  echo "Build artifact missing. Run the build before stopping." >&2
  exit 2
fi

exit 0
```

**Comment 1, the gate.** This part is sound. Exiting with code 2 hands the stderr message to the teammate as feedback, and the teammate continues working.

**Comment 2, `team_name`.** Please drop it. The field holds a session-derived team name, is deprecated, and will be removed in a future release. The other event-specific field, `teammate_name`, gives the name of the teammate about to go idle and is what this log needs.

**Comment 3, `agent_id`.** On this event, that common input field identifies the in-process teammate going idle. It requires Claude Code v2.1.290 or later and may be absent, so nothing that reads the log should count on it. Suggested line:

```bash
echo "$input" | jq -c '{teammate_name, agent_id}' >> ~/teammate-idle.log
```

**Comment 4, scope.** The description says a matcher will later restrict the gate to one teammate. `TeammateIdle` hooks have no matcher support and fire every time, so the script itself would have to test `teammate_name`.